Dana supervises trainees at a property management company and wants their new Claude Cowork tasks to begin with manual sign-off. She worries that changing anything will disrupt the senior staff's habits or the scheduled task that compiles the weekly vacancy report.

On Team and Enterprise plans, the fitting control is **Start new tasks in "Automatically approve" mode** in **Organization settings > Capabilities**. Turning this organization setting off keeps "Manually approve" as the default. Users who have already picked a mode keep it, so senior staff who chose "Automatically approve" stay with that choice, and scheduled tasks aren't affected. The setting only fixes the starting point, because members can switch modes within any session. Removing "Automatically approve" from the mode selector altogether takes the other setting, **Allow "Automatically approve" mode**.